**Q: I want to configure only one tool in `browser_toolset_20260801` on the Claude Messages API. My understanding is that I can skip the others, but a misspelled key will fail instead of being ignored. Is that how it works?**

Yes, both parts are right. In `BrowserToolsetConfigs`, the object that holds per-member configuration for that toolset, every member tool is an accepted key, and a member's defaults apply wherever its key is absent. Supplying only `wait` leaves `scroll`, `type` and the rest on their defaults.

Unknown keys are rejected. The reason is that the object's field set is the complete member set of this toolset version, so a key that doesn't match a member name, including a typo such as `scrol`, has nothing to refer to.